**`mcp-server-typescript`: the renamed directory**

`mcp-server-typescript` is the directory that holds the Managed Agents MCP server, an example for Anthropic's Claude Managed Agents, in the claude-quickstarts repository. It replaces `cma-mcp`, the name used when the example lived in claude-cookbooks.

```
old (claude-cookbooks):   managed_agents/cma-mcp
new (claude-quickstarts): managed-agents/mcp-server-typescript
```

The rename has a practical consequence for the stdio server, one of the example's two transports. Anyone who registered it with an absolute path has to register it again from the new location.